**Q: How much money does it really save to send a mid-conversation change as a message instead of editing the request's top-level fields? I want numbers.**

Anthropic measured both ways on the Messages API with Claude Fable 5.1, Claude Opus 5.5, and Claude Sonnet 5.5. The prompt-cached conversation held about 100,000 tokens, including the model's first reply with its thinking.

- Editing the system prompt cost up to $1.26 USD, about 25 to 50 times the cost of the same text sent as a mid-conversation system message.
- Changing `effort` at the top level cost up to $1.02 USD, 20 to 40 times the cost of changing it in a message.
- Either change made in a message cost up to $0.026 USD.

The message forms keep the cache. Per-message effort is in beta, and support for each form depends on the model.